**I spend most of my week putting together slides for clients and our investment committee. Which kinds of presentations can Rogo actually build?**

Rogo, the finance research platform powered by Claude and listed on the Claude Marketplace, builds pitch books, investment committee memos, CIMs (confidential information memorandums), valuation packs and industry overviews. Its listing also mentions other client-ready materials, so those five types are examples rather than the full set. For someone preparing both client slides and committee papers, pitch books and investment committee memos are each named explicitly among the documents Rogo creates.